**A screen full of decimals**

Priya, a student building her first document search for a Claude chatbot, runs a sample sentence through her new script. The terminal fills with a long run of positive and negative decimals. She suspects that something broke, since she expected keywords or a summary.

Nothing broke: that output is the embedding. An embedding is produced by feeding text into an embedding model, which outputs a long list of numbers representing different qualities or features of the input. According to the Claude Academy course on Claude with Google Cloud's Vertex AI, each number ranges from -1 to +1, so negative values are expected. The course uses the model `text-embedding-005`. Inputs as different as "That movie wasn't great" and "abcd" each become a list of numbers in the same way. Priya's next step is comparing these lists mathematically to find the passages closest to a question.